**If my linked customer paid for a request, I'd expect it to vanish from my own Console entirely. Is that how it works?**

Only the cost is missing from your side. On your User profiles page (https://platform.claude.com/customers/user-profiles), a customer-paid Linked billing request is included in **Requests** and **Tokens**, because you named that customer's user profile when you sent it. **Your spend** leaves it out, since the customer's Claude organization paid. That pattern, counts rising while spend holds still, is the expected result when you test. Give the page time before drawing conclusions: it refreshes about once an hour, and an individual request can take a few hours to appear. Linked billing is in beta as part of Claude Platform OAuth.